**`0x02` compared with `0x01`**

`0x02` marks a leaf version, a fixed set of event fields, in the beta Access Transparency transparency log served by the Claude Compliance API. Its required fields match version `0x01` one for one: `id`, `type`, `created_at`, `accessed_at`, `organization_id`, `organization_uuid`, `workspace_id`, `accessor_department`, `reason_code`, `actor`, and `resource_details`, 11 in total. The single difference in the field set is an optional addition, `user_profile_id`. That value is the ID of the user profile under which the accessed or preserved data was created.